# Troubleshooting questions for the Notion API

These answers follow the endpoint reference of the `notion-api` skill, from the notion plugin in `anthropics/claude-tag-plugins`, which targets `Notion-Version: 2025-09-03`.

**Why does a search miss a phrase that appears in a page's body?**
`POST /search` matches titles only. Its body is `{query, filter:{property:"object", value:"page"|"data_source"}, sort:{direction, timestamp:"last_edited_time"}, start_cursor, page_size}`, and dropping `query` makes it list every accessible object.

**Why does fetching a page return no body text?**
`GET /pages/{id}` supplies metadata and properties. The body is not part of that response and has to be read through block children.

**How can only some properties be selected?**
Both `GET /pages/{id}` and the row query accept `filter_properties`. On the page call, repeating the parameter selects a subset of properties. On the query it is written `?filter_properties=PROPERTY_ID` and is likewise repeatable.

**Which call returns a database's rows?**
Rows belong to a data source, the object inside a database that owns the schema and rows. The call is `POST /data_sources/{id}/query` with `{filter?, sorts?, start_cursor?, page_size?}`, and what comes back is page objects.

**Can a block be converted to a different type by updating it?**
It cannot. `PATCH /blocks/{id}` takes `{<type>: {...}, archived?}` and updates the block's content, but the block's `type` cannot be changed.

**Is a deleted block gone for good?**
`DELETE /blocks/{id}` only archives the block, which is a soft delete. Sending a `PATCH` with this body brings it back:

```json
{"archived": false}
```